**Sent Claude a comment on a page Claude Tag published from our channel. No reply. Now what?**

Ask in the Slack thread. A message there reaches Claude whether or not it is still watching the page for comments, and Claude can pick the page back up from the link it posted earlier.

Watching can end because someone asked Claude in the thread to stop watching that page, in which case comments no longer reach it. Either way, the fix is the same: go to the Slack thread that published the page, mention `@Claude`, and repeat the change you wanted.